**What can be configured beyond the compaction threshold?**

Developers replacing the tool runner's client-side summarizing in the Claude TypeScript or Ruby SDK usually set the token trigger first, choosing any value from 50,000 upward. The trigger is not the only setting available for server-side compaction through the `compact_20260112` edit (beta `compact-2026-01-12`). Two further options exist: custom `instructions` and `pause_after_compaction`.